`manifest_error` is a string-or-null field in the plugin marketplace validation report returned by the Claude Enterprise Plugins API. It is set when nothing could be validated: the repository or archive could not be read, or `marketplace.json` is missing, malformed or over a limit. In all other cases it is null. The companion field `manifest_error_code` gives a stable identifier for that error, such as `marketplace_sync_manifest_not_found`, and is null whenever `manifest_error` is null.